**When a published Claude Code page is too big**

Large embedded images are the first thing to check if Claude Code can't publish a page to claude.ai for size reasons, since they usually cause that failure. Two numbers apply. The rendered page can be no bigger than 23 MiB, and going past 16 MiB works only on Claude Code v2.1.348 or a newer version. These thresholds make up the rendered size constraint on Claude Code artifacts.